Handed a blank template, a technical writer at a medical software firm has to decide what to record about an AI system classed as high-risk in Europe, and whether the job ends at release. Anthropic's Enterprise AI Transformation Guide for Life Sciences, in describing what the EU AI Act requires of "high-risk" systems, says technical documentation must be maintained throughout the lifecycle. It names five things the documentation covers: design, data characteristics, testing, change logs and instructions for use. The writer can give each of the five its own heading in the template. Because the documentation is maintained across the whole lifecycle, the work continues after release, and the change logs keep growing as the system is modified. The guide says this requirement is triggered by the high-risk classification, which applies to certain life sciences AI systems at organizations operating in Europe or serving European patients.